A device with Claude Desktop can work in two ways: users sign in to claude.ai in the standard app, or the app runs as Claude Desktop on 3P, using the inference provider or bootstrap server that the organization configured. An administrator who wants to prevent users from moving between these sets a key in the managed source, for example the MDM profile. From version 4.16336.0 onward, that key is `deploymentMode`. The values `3p` and `1p` restrict the device, while `any` matches leaving the key unset.